Where a missing credential shows up depends on how you call the Claude API. With the Python SDK or the TypeScript SDK, the failure happens on your side: nothing is sent, so no HTTP status comes back and there is no 401 for your code to catch. A request that does reach the API while lacking both the `x-api-key` header and the `Authorization` header is rejected with status 401 and the error type `authentication_error`.